A team lead, Oren, reviews prompts written by junior developers for the Claude API and wants a quick way to judge an opening sentence. So far he has gone by gut feeling, which is hard to teach.

Anthropic's "Building with the Claude API" course offers a model he can show them. Its example opening line is "Generate a one-day meal plan for an athlete that meets their dietary restrictions." That sentence immediately tells Claude three things. The action to take is to generate. The thing to create is a meal plan. The key constraints are that it covers one day, is for an athlete and meets dietary restrictions. Oren can ask of each junior's first line whether it names the same three elements: an action, a thing to create and the key constraints.